**Q: Going by the name, Task Manager for GoHighLevel can only touch tasks, right? I'd need something separate for invoices or my calendar?**

No, it reaches well beyond tasks. According to its listing in the Claude marketplace, the Task Manager for GoHighLevel plugin gives access to all MakeBox tools for GoHighLevel. The listing puts that at more than 700 actions, and it names contacts, conversations, calendars, deals, workflows, invoices, emails and social posts among the areas they cover. Invoices and calendars are both on that list, so the same plugin covers them.